An engineer at a language-tutoring company is adding a way for partner schools to pay for their own Claude API usage. His first draft attaches a new header to every call the backend makes, including nightly jobs unrelated to the schools, because he assumes the whole integration needs it.

He is using Linked billing, which lets customer organizations link to an app and be charged for the requests it bills to them. On the Claude API it is in beta, and its beta header is:

```
user-profiles-billing-2026-10-01
```

Only requests that send `billing_policy` need this header. The tutoring requests that include `billing_policy` must carry `user-profiles-billing-2026-10-01`. The nightly jobs don't send `billing_policy`, so he can drop the header from them and add it only in the code path that sets that field.